A volunteer runs the newsletter for an animal shelter. Last month he sent 1,000 messages, 960 arrived and 40 came back, and he cannot tell whether that is a problem.

Two email metrics from the `performance-report` skill, in the marketing plugin of Anthropic's knowledge-work-plugins repository, answer him. Delivery rate is emails delivered divided by emails sent. The skill's benchmark range is 95-99%, and the rate shows list health and sender reputation. Bounce rate is bounces divided by emails sent, with a benchmark under 2%, and it shows list quality and data hygiene.

His delivery rate is 960 / 1,000, or 96%, which sits inside the range. His bounce rate is 40 / 1,000, or 4%, double the 2% ceiling. By the skill's reading, that points him toward the quality and hygiene of his mailing list.